A developer packaging a small TypeScript service notices that the build output contains large parts of the Claude client library that his code never touches. He is considering copying just the pieces he needs into his own repository.

Upgrading the Anthropic TypeScript SDK is the simpler route. Version 0.126.0 (2026-09-15) shipped two performance improvements aimed at bundlers, the build tools that combine modules into the final output. First, it added this setting so that bundlers can drop unused modules:

```json
"sideEffects": false
```

Second, it marked classes as pure so that bundlers can drop unused classes. Both changes were made inside the SDK, and the actual removal is done by the bundler. He should install 0.126.0 or later, rebuild, and compare the output size before resorting to copying code.